**Does OpenTelemetry tracing for the Claude API tie me to one monitoring vendor? Also, is "span" just another word for "trace"?**

No on both counts. OpenTelemetry belongs to no single vendor: it is a vendor-neutral standard, and most observability platforms support it.

The two terms describe different scales. A *trace* records one request in full as it moves through your system. A *span* is a single step inside that trace. With Claude, a model request is one example of a span, and a tool use is another. Suppose a user asks your app a question, Claude requests a tool, the tool runs, and a second model request produces the answer. Those steps are spans, and the complete record that holds them is the trace.